An IAM role that already calls Claude Platform on AWS with AWS Signature Version 4 (SigV4) signing may lack one permission if you start using its credentials to mint time-limited tokens, called short-term API keys, for another process. The generating role keeps everything SigV4 callers require, among them the two STS actions `sts:GetWebIdentityToken` and `sts:TagGetWebIdentityToken`. Because the token counts as API key authentication, the role must additionally be granted `aws-external-anthropic:CallWithBearerToken`.